**Q: I set `token_lifetime_seconds` to 3600 on my Claude API federation rule, but a minted token lasted only ten minutes. Bug?**

That result fits the cap on minted tokens. On the beta endpoint `POST /v1/organizations/federation_rules`, `token_lifetime_seconds` accepts 60 to 86400 seconds and defaults to 3600 (one hour), but each minted access token is capped at:

```
max(60, min(token_lifetime_seconds, 2 × remaining assertion validity))
```

If the assertion you exchanged had 300 seconds of validity left, twice that is 600 seconds, which is below 3600, so the cap is ten minutes. With only 20 seconds left, twice that is 40, and the formula raises the cap to 60 seconds. A larger `token_lifetime_seconds` cannot push a token past twice the assertion's remaining validity in the 300-second case.